**Q: What does Claude actually look at when it validates a Cowork plugin by hand?**

When `claude plugin validate` is unavailable, Anthropic's create-cowork-plugin skill lists four manual checks. First, `.claude-plugin/plugin.json` must exist and contain valid JSON with at least a `name` field. Second, that name must be kebab-case, meaning lowercase letters, numbers and hyphens only. Third, any component directories the plugin references (`commands/`, `skills/`, `agents/`, `hooks/`) must exist and hold files in the expected formats: `.md` for commands, skills and agents, and `.json` for hooks. Fourth, each skill subdirectory must contain a `SKILL.md`. Claude then reports what passed and what didn't.